Streaming input in the Claude Agent SDK lets the application speak first. It can provide additional context, adding information that Claude needs without waiting for Claude to ask for it. Streaming input is also the choice for building chat interfaces, where users send follow-up messages during long-running operations.